**Preview on pull request, apply on merge**

To make code review the gate for Managed Agents changes, have pull requests print a plan that changes nothing, and apply for real only on a push to the default branch, where merging counts as approval. The job starts where `claude-lock.json` (the tracked resource IDs) lives, usually the repository root, and commits that file at the end. It lists the project's resource directories, because walking `.` also applies look-alike files elsewhere. With the Anthropic CLI, the two steps are `ant apply --dry-run agents environments` and `ant apply --yes agents environments`.